To keep its backend small, a songwriting-feedback app lets the phone remember the ID of each uploaded lyric sheet and send it back with "review this." The server drops whatever ID arrives into its request to Claude. With the Files API this is unsafe: files are accessible to the whole workspace rather than to one end user, so a user-supplied ID would let one songwriter read content that another uploaded.

An application should never accept `file_id` values from end users or other untrusted sources. File IDs are server-side references, and the mapping between users and their files lives in the application. Here the phone names a song using the app's own record, the server confirms that the song belongs to the signed-in user, looks up the stored `file_id`, and only then places it in the Messages request's `document` block.